How many held-back cases does a pass/fail eval need? A developer building a Claude-powered chess-puzzle explainer can either write more cases or run the existing ones more often, and wants to know what each buys.

For a binary pass rate, the half-width of the 95% confidence interval is roughly:

```
1/sqrt(n·reps)
```

Here `n` is the number of test cases and `reps` is how many times each prompt is repeated. With 25 test cases at 2 reps, the margin is about ±14 points. With 50 cases at 2 reps, it narrows to about ±10. Since the formula multiplies the two, reps and test-set size are two knobs on the same dial. When planning an eval hill-climb, the developer should work out the figure for the actual set and choose with that margin in view.